Provider keys in a Claude for Office bootstrap response (the per-user JSON an admin's endpoint returns to the add-in) are the manifest's cloud config keys applied to one user. Examples include `gateway_url`, `gateway_token`, `aws_role_arn` and `gcp_region`, with the same names and meanings as in the manifest. Returning `gateway_api_format: "vertex"` also requires `gcp_project_id` and `gcp_region`, either in the response or at a lower layer, because both are path segments in the Vertex `:rawPredict` URL that the add-in constructs. The `"bedrock"` format needs no extras.